A wedding DJ's playlist builder saved a set that ended abruptly in the middle of a song title. The save tool has a strict Zod schema, and validation reported no problem.

A schema checks shape, and a truncated tool input can still satisfy it. In the Claude TypeScript SDK's beta tool runner with `stream: true`, the defence is the turn's `stop_reason`, the field that says why the turn ended. After `finalMessage()`, a turn that holds a tool call should continue only when that value is `tool_use` or `pause_turn`:

```typescript
for await (const messageStream of runner) {
  const message = await messageStream.finalMessage();
  const hasToolUse = message.content.some((b) => b.type === "tool_use");
  if (hasToolUse && message.stop_reason !== "tool_use" && message.stop_reason !== "pause_turn") {
    throw new Error(`tool input cut off by ${message.stop_reason}`);
  }
}
```

Here `runner` comes from `client.beta.messages.toolRunner`. Stopping at this point keeps the save tool from executing. It matters because `@anthropic-ai/sdk` releases before 0.121.0 run that turn's tools anyway. The loop should also stop on `refusal` or `schema_enforcement_failed`.